**`BetaWebSearchResultBlock`**

`BetaWebSearchResultBlock` is the object for one web search result in the Claude API beta Messages reference. Its `type` is `"web_search_result"`, and it has four other fields: `encrypted_content`, `page_age`, `title` and `url`. Three of these are strings, while `page_age` is a string or null. The input version, `BetaWebSearchResultBlockParam`, carries the same fields but makes `page_age` optional.

```
BetaWebSearchResultBlock
  type: "web_search_result"
  encrypted_content: string
  page_age: string or null
  title: string
  url: string
```